**Steering and interrupting in Claude Managed Agents**

Steering in Claude Managed Agents means sending a `user.message` to a session while it is running. The agent may pick the message up at the next turn boundary. Interrupt and redirect is the more direct pattern, using two events in order:

```
user.interrupt
user.message
```

The first event stops execution, and the second gives the agent its new direction.